Mireille leads early research at a small biotech working on a fibrotic lung condition. Her team has a spreadsheet of candidate proteins, and every week someone spends hours in a browser looking up which of them have real evidence tying them to the disease. She wants to ask those questions in conversation and get to a shortlist sooner.

The Open Targets connector for Claude fits this job. It gives Claude access to the Open Targets Platform, a resource for identifying and prioritizing therapeutic drug targets based on their associations with diseases. With the connector set up, Mireille can use Claude to explore the supporting data behind a candidate, prioritize drug targets, and assess disease associations more quickly. As an individual user, she connects it under Settings > Connectors by finding "Open Targets" and clicking "Connect".